**`repository_id` and `repository_owner_id` in a federation rule**

`repository_id` and `repository_owner_id` are GitHub claims that pin a Claude Admin API workload identity federation rule to one repository and its owner. Claim values in the rule's `match` are strings, so both IDs need quotes. The GitHub CLI prints them, repository ID first:

```bash
gh api repos/OWNER/REPO --jq '.id, .owner.id'
```

Paste each one between quotes in the `match` argument of `client.beta.organization.federation.rules.create` in the Python SDK:

```python
"claims": {"repository_id": "<repo-id>", "repository_owner_id": "<owner-id>",
           "ref": "refs/heads/main", "event_name": "push"}
```